**`BetaManagedAgentsSessionUsageSnapshot`**

`BetaManagedAgentsSessionUsageSnapshot` is an object in the beta Claude Managed Agents API that gives a point-in-time snapshot of a session's cumulative usage. It has seven fields, and every one of them is optional. They cover running time, token counts, list cost and usage of server-executed tools.

```
active_seconds: optional number
cache_creation: optional BetaManagedAgentsCacheCreationUsage
cache_read_input_tokens: optional number
input_tokens: optional number
list_cost: optional BetaMonetaryAmount
output_tokens: optional number
server_tool_use: optional BetaManagedAgentsServerToolUsage
```